**Q: I'm new to this. For a chain of clinics, I assumed the datapack-builder skill would show revenue per visit as an ordinary number, since visits are just a count. Is that how it works?**

No, revenue per visit takes currency format. In healthcare and services data packs, the datapack-builder skill from Anthropic's investment-banking plugin (in the financial-services GitHub repository) treats the two metrics differently. Visits and locations are plain numbers with no $ sign, while revenue per visit is currency. Rates, such as payor mix and same-store growth, are percentages.

The skill's rule for mixed contexts is that each metric gets its own appropriate format. Its retail example works the same way: the store count uses number format, and revenue per store uses $.